**Session connection URLs from a hosted browser provider**

A session's connection URL, issued by a hosted browser provider, can have a key embedded in it. When you use it with the beta browser toolset in the Claude Python or TypeScript SDK, handle it like the provider's API key: neither value should appear in logs, in tool results, or in error text. Session recording is a separate matter. If the provider records, the recording duplicates everything Claude saw and typed, and it falls under the provider's retention terms.